**Prior Auth Review sample skill: what it does**

The Prior Auth Review sample skill, also called the Prior Authorization skill, is a sample skill for Claude that works on prior authorization requests. It digests the documentation in a request packet and performs several initial checks. Those checks are meant to be verified by a human reviewer, so a person confirms the results that the skill produces. The skill can be added in Claude.ai or installed in Claude Code.